A release engineer uses the `ant` command-line tool in a build job that drafts changelogs. The build machine already has `GOOGLE_CLOUD_PROJECT` set, so he expects calls to go through the company's Google Cloud project. They don't, and adding a base URL changes nothing.

The `ant` CLI uses Claude Models on Google Cloud (Anthropic managed) only when the project, workspace ID or location is set. Setting `GOOGLE_CLOUD_PROJECT`, the base URL, or both isn't enough. The CLI takes the settings as flags:

| Setting | Flag |
| --- | --- |
| Project ID | `--google-cloud-project` |
| Workspace ID | `--google-cloud-workspace-id` |
| Location | `--google-cloud-location` |
| Base URL | `--google-cloud-base-url` |

He can pass `--google-cloud-project` and `--google-cloud-workspace-id`, or export `ANTHROPIC_GOOGLE_CLOUD_PROJECT` and `ANTHROPIC_GOOGLE_CLOUD_WORKSPACE_ID`. The CLI should be on its latest version, because a version without support for this offering ignores the `ANTHROPIC_GOOGLE_CLOUD_*` variables.